`enum` lists the permitted values of a field in a Claude structured outputs schema, `const` gives a single one, and the output matches them exactly. Each value must be a string, number, boolean, or null. Complex types inside an enum return a 400 error.

```json
{ "type": "string", "enum": ["draft", "published", "archived"] }
```

JSON outputs and tools with `strict: true` both follow this rule, though some rules and limits differ on Claude 5.5 and earlier models.